**We already have DLP rules written in our security tool. Am I right that Claude Enterprise can use those instead of making us start over?**

That's right. Inference hooks connect Claude to the data security tools your organization already runs, and they work with security vendors. Through them, your data loss prevention (DLP) and security policies can apply to prompts and tool calls while people work. Your team keeps the policies it has written and applies them to Claude. Admins manage inference hooks in Organization settings. Anthropic announced their general availability for Claude Enterprise on November 5, 2026.